The Greenhouse listing in the Claude marketplace presents the official Greenhouse MCP server, a connector that links Claude to an entire Greenhouse recruiting workspace. According to the listing, the server supplies more than 150 tools, and through them a user can search, analyze and update hiring data by asking Claude in plain language. The listing states that its reach is the whole workspace.